# Stability of channel and workspace IDs in the Claude Tag API

The Claude Tag API, a beta for Claude Enterprise organizations only, gives each Slack channel that it holds a settings record for an ID beginning with `slch_`. Workspaces get IDs beginning with `slws_`. These IDs are separate from the IDs that Slack assigns, and they can change.

Exactly two events change such an ID. The first is removal: the channel or workspace is removed and later set up again. The second is replacement: while read-only mode is off, someone sets a channel up again in claude.ai, and this can replace the channel's record. In both cases, the earlier ID returns `404` from then on.

Replacement affects only channels that meet two conditions together. The channel must have been set up with no settings, as happens through Claude's first use, through adding Claude in Slack, or through a request that carried no settings. In addition, nobody can have stored a setting on it or attached a Claude Tag Bundle to it since then. Two values look like stored settings but don't count. One is the model that a code channel starts with. The other is a reply mode that a person picked in Slack, even if a read of the channel returns it.

For this reason, an integration should key its records by Slack's own IDs. It can then filter List Slack Channels by `slack_workspace_id` and `slack_channel_id` to find the current `slch_` ID.

Enterprise Grid, Slack's grouping of several workspaces under one company, adds a variation. A channel shared with a whole Grid can be stored under the Grid's Slack org ID, which starts with `E`. That ID is then the channel's `slack.workspace_id`, and it is the value to pass as `slack_workspace_id` when listing those channels.